**Finding out which Claude account you're in, and changing it**

When you can't tell whether you're working in your own personal Claude account or in your Team or Enterprise organization account, look for the blue checkmark. It appears next to the account in use once you click your initials or name, which sit at the lower left corner of the screen. To move over, select the account without the checkmark, and Claude then shows that account's own chats and projects. This way of switching covers two accounts that share one email address.